# How to check an ID token from signing in with Claude

When a person signs in to your app with Claude (a Beta Service on Claude Platform), your app receives an ID token, a signed JWT that describes them. Validate it before you read any claim for your own purposes.

1. **Fix the algorithm.** Your app's ID tokens are signed with ES256 unless you switched the app to RS256 in the Claude Console. The discovery document at `https://identity.anthropic.com/users/.well-known/openid-configuration` advertises both. Don't copy that list into your verifier: allow only your app's own algorithm, apart from the period of a switch.
2. **Find the key.** Fetch the key set from the discovery document's `jwks_uri` instead of hardcoding keys. It contains P-256 elliptic curve keys for ES256 and RSA keys for RS256, each labeled with a `kid` and an `alg`. The token's header names the `kid` and `alg` of its signing key, so pick the key that matches and verify the signature with it.
3. **Compare issuer and audience.** Expect `https://identity.anthropic.com/users` in `iss` and your client ID in `aud`.
4. **Check the times.** `iat` is the issue time, and `exp` comes 10 minutes later. Before the time in `nbf`, the token isn't valid.
5. **Check the nonce.** If your authorization request included a `nonce`, the sign-in's ID token returns it, and you should confirm that it matches. If you sent none, the claim is absent.

A validated token offers two further claims: `jti`, a unique ID for that token, and `auth_time`, the moment the person last authenticated to Claude.

ID tokens returned by a refresh are slimmer. They have no `nonce`, `auth_time`, `email_verified` or `amr`, so skip step 5 for them.